A graduate student who writes Rust for a research lab opens the anthropics/anthropic-sdk-rust repository on GitHub, planning to send in a small fix, and wants to know which legal document governs what she hands over and who is on the other side of it. The document is the file CLA.md, titled Individual Contributor License Agreement ("Agreement") v2.2. It covers the Anthropic SDK for Rust project, the library that gives Rust applications access to the Claude API. The other party is Anthropic, PBC, which owns and manages the project. Throughout the text, Anthropic, PBC is called "the Company" and the SDK is called "the Project", so wherever she reads a promise made to or by the Company, it refers to Anthropic, PBC.